The `performance-review` skill in Anthropic's human-resources plugin (GitHub repository anthropics/knowledge-work-plugins) includes the tip "Make development actionable," which concerns the development guidance given in a review. It contrasts two suggestions. "Improve communication" is labeled vague, and "Present at the next team all-hands" is labeled actionable, since it names a concrete thing the employee can do.